**Q: Am I right that dropping a Markdown file into a Claude Code plugin's `commands/` folder is enough to get a slash command, without listing it anywhere?**

Yes. Anthropic's plugin-structure skill says that all `.md` files in the `commands/` directory load automatically and integrate as native slash commands in Claude Code. In the skill's example, `review.md` gives the `/review` command, `test.md` gives `/test` and `deploy.md` gives `/deploy`. Each command is a Markdown file with YAML frontmatter, the block between the `---` lines, which holds `name` and `description`. The implementation instructions follow it:

```markdown
---
name: command-name
description: Command description
---

Command implementation instructions...
```